**When I resume a Claude Code subagent, does it only get a summary of what it did before?**

No, it gets everything. A subagent in Claude Code is an assistant that handles a delegated task in its own context window, and a resumed one retains its full conversation history. That covers all previous tool calls, their results, and the subagent's reasoning. If it spawned background subagents of its own, the results they delivered while it ran are in the history too.

Check your version if recent work seems to be missing. Before Claude Code v2.1.304, a subagent that Claude messaged or resumed right after it finished could forget its most recent work.